An online furniture store generates product descriptions with code that never used thinking. Moving to Claude Sonnet 5.6, its developer wonders how much work the model should put into each blurb.

The control is effort, set with `output_config.effort` (`outputConfig.effort` in the Java and PHP SDKs, `OutputConfig.Effort` in C# and Go). On Claude Sonnet 5.6 the default is `medium`, which is the usual starting point. Code that ran without thinking, like this store's, should start at `low`:

```json
{
  "model": "claude-sonnet-5-6",
  "output_config": { "effort": "low" }
}
```

Treat that as a first trial. Run real product listings through several levels and compare quality and cost, because a given level might not produce the same amount of thinking on Claude Sonnet 5.6 as it does on other models.